The Code Modernization Playbook, published by Anthropic, claims that development teams deliver features dramatically faster once they are freed from the constraints of legacy systems. In its account, multi-month projects compress to weeks. The cause it gives is the elimination of technical barriers that previously required specialized knowledge and careful orchestration. The playbook places this claim under the return it calls "Speed and scale."